**We maintain our own component library. How do I get Claude Design to use our real components instead of lookalikes?**

Import your design system with this command in Claude Code:

```
/design-sync
```

It pulls the design system into Claude Design, so whatever you build starts from your existing components. You can bring in a single system or several, from a GitHub repo, design files, raw uploads or your local codebase. Claude then builds with those real components, compares its own output against your design system, and makes corrections before you see them.